When a task calls for an actual file, such as a slide deck, a workbook or a formatted report, Claude can build it from a natural-language request in the Claude apps. The outputs are .pptx for PowerPoint, .xlsx for Excel, .docx for Word, and PDF. Two delivery routes exist: downloading from the conversation or saving directly to Google Drive. Anthropic calls this capability code execution and file creation. All plans have it, though Team and Enterprise organization owners can disable it, and creating files uses more of your plan's usage limit than normal chats do.